The IT director of a logistics firm is the Primary Owner of its Claude Enterprise organization. Her colleagues can all download their chats from their personal settings, yet her own screen has no button for it, and she suspects a bug.

Nothing is broken. On Claude Team and Enterprise plans, Primary Owners don't see the "Export data" button in their personal settings. Their route is a different export with a wider scope: they export the whole organization's data from Organization settings > Data and privacy. The personal button that her colleagues use shows up for members once an owner turns on "Allow members to export their own data", but that setting doesn't add the button for a Primary Owner. She should go to Organization settings > Data and privacy instead.